**Why images on an eval page are `data:` URIs**

An image on a hand-made eval or hillclimb page (an extra page beside `report.html` in the `claude-api` skill's tooling) is written into the file as a `data:` URI. The reason is the policy such a page declares so that embedded content, such as model output, cannot reach the network. That policy reads, character for character:

```
default-src 'none'; script-src 'unsafe-inline'; style-src 'unsafe-inline'; img-src data:
```

It belongs in a `Content-Security-Policy` meta tag on the page.